Extended thinking (a `thinking` type of `"enabled"` plus `budget_tokens`) is deprecated on Claude Platform, yet a pair of situations still justifies it. One concerns the model: it rejects adaptive thinking, and you need it to think. The other concerns the code: you maintain something that already sets a thinking budget, and the migration hasn't happened yet. Outside those situations, use adaptive thinking, even on a model that would accept either mode.